**A memory that stores a file name by accident**

After writing to a Managed Agents memory store from the shell, a developer may find that the memory reads `@./notes.txt` rather than the notes themselves. This happens when the file reference was given on a scalar flag that Anthropic's `ant` CLI passes through unchanged. The fix is to set the same field in a stdin body (a heredoc, for example), where `@path` gets expanded. The flag with this behavior is `--content` on `ant beta:memory-stores:memories`.